**503 from the Compliance API remote session endpoints: unreadable tags**

A 503 error from the Claude Compliance API's remote session endpoints, which are available to Claude Enterprise organizations, can mean that the API could not read a session's tags (user-set labels such as a cost code). One session with unreadable tags is enough to fail the whole request. Retry the request with backoff. This applies to `GET /v1/compliance/apps/sessions/remote` and to `GET /v1/compliance/apps/sessions/remote/{session_id}/messages`, since both return a `tags` object.